**Q: Can I tell from the Claude API whether a telemetry destination has been hitting errors, or do I need to look somewhere else?**

The list call itself carries that information. In the example response for List Telemetry Destinations (`GET /v1/organizations/telemetry_destinations`), each destination has a `delivery_health` object, and its `traces` entry holds three fields: `last_error`, `last_error_at` and `last_success_at`.

```json
"delivery_health": {
  "traces": {
    "last_error": "last_error",
    "last_error_at": "2019-12-27T18:11:19.117Z",
    "last_success_at": "2019-12-27T18:11:19.117Z"
  }
}
```

In the example, `last_error` is a string and the other two are timestamps. Read them at `delivery_health.traces`, not from the destination's top-level `traces` object, which holds fields such as `content_mode` and `enabled`.